Fast mode's dedicated rate limit governs Claude API requests sent with `speed: "fast"` and stands apart from standard rate limits. The Rate limits page in the Claude Console shows an organization's values. Exceeding the limit brings a `429` error, and the `retry-after` header on that response says when capacity is available. Claude Models on Google Cloud (Google managed) is different: Google Cloud manages rate limits and quotas on that platform.